Running the stronger model directly is the cheaper route once consultations happen on most tasks. Anthropic's evidence comes from chart reading on Claude Managed Agents, where Claude Fable 5.1 alone at `medium` effort scored 67.5. A two-model setup averaged 65.0 at $0.47 USD a chart on August 30, 2026, a match within run-to-run noise at about 1.8 times the cost per task. That setup was a low-effort Claude Opus 5 executor consulting a Claude Fable 5.1 advisor, tested on Surge AI's Chartography benchmark.